`ListStatements` is the Amazon Redshift Data API action that lists submitted SQL statements. As documented in the redshift-api skill of Anthropic's claude-tag-plugins repository, its `StatementName` filter matches by prefix and is case-sensitive. The `Status` filter accepts `SUBMITTED`, `PICKED`, `STARTED`, `FINISHED`, `FAILED`, `ABORTED` or `ALL`, and omitting it returns only finished statements. `MaxResults` ranges from 0 to 100, and `NextToken` pages through further results.

```json
{"StatementName": "prefix", "Status": "FINISHED", "MaxResults": 50, "NextToken": "..."}
```